The server's retry of a failed agent is the usual first response to a failure in a Claude Managed Agents workflow run (beta), one execution of an agent-written program that runs many agents. The server typically runs the failed agent one more time on a new thread, although this is not guaranteed, and the run's other agents keep working meanwhile. Should the agent fail a second time, the program either handles the failure or allows it to end the run.